Professor Adeyemi has assigned the same take-home economics essay for years. He now suspects that a student could produce an acceptable answer with a chatbot in minutes, and he is unsure whether the grade still reflects learning.

Claude Academy's AI Fluency for Educators course takes up this concern in Lesson 4, "Applying AI Fluency to learning materials and assignments." Its video addresses the challenge of maintaining academic integrity when students also have access to AI. The emphasis is that AI fluency helps educators design assessments that promote authentic learning. The lesson's exercise gives him a place to practice: in the knowledge check quiz option, setup includes referencing his learning objectives, explaining the level of understanding being assessed, discussing his approach to academic integrity with the AI, and indicating whether the assessment is formative or summative.